The proxy fix is scheduled for next week, but Gareth keeps seeing the same stuck coding session return. It gets picked up, sits silent, gets stopped, and then starts over. He leads a mobile app team and wants the cycle to end now.

His company uses a Claude Code self-hosted environment (public beta on Team and Enterprise plans), in which runners inside its network serve cloud sessions. When a proxy blocks a session's first message, the session keeps that message pending. A runner that can serve the session's owner then picks the session up again, and until the proxy is changed, the session waits the same way each time.

To stop the retries, Gareth should archive the session in claude.ai/code. Once the proxy passes the session's streaming response through unbuffered and lets it stay open, he can start a new session and check that Claude answers.